**Finding every sharer when several people share in a Zoom meeting**

More than one participant may be sharing in a Zoom meeting, and a Windows Meeting SDK app capturing shares needs all of their user IDs. The participants controller, which video capture relies on for its user list, is not where share capture looks; according to the partner-built Zoom plugin's guide (anthropics/knowledge-work-plugins), the list of sharers comes from the share controller. The method it recommends for the multiple-sharer case is `GetViewableSharingUserList()`.

```cpp
IList<unsigned int>* sharingUsers = g_shareController->GetViewableSharingUserList();

if (!sharingUsers || sharingUsers->GetCount() == 0) {
    std::cout << "No one is sharing" << std::endl;
    return 0;
}
```